**Can an agent's command ask the dispatcher for a work secret?**

A command that an agent runs inside a self-hosted Claude Managed Agents sandbox is able to open a connection to the dispatcher's port, but it comes without the credential that the dispatcher demands. Work secrets go only to requests bearing the Kubernetes service-account token or the nonce (a random value made for one sandbox), and the `worker` container where the command runs has neither. The connection itself is possible because the `fetch` container in the same pod connects to that port, and a Kubernetes NetworkPolicy applies to entire pods.